Anthropic's Applied AI team found a pattern of enterprise agent deployments that benefited from folding routers, planners and domain subagents into the main agent loop, according to Anthropic's October 22, 2026 article on the subject. The comparisons covered several enterprise deployments. A single agent with skills, whose short descriptions the agent sees and which load fully only when needed, frequently outperformed both the one-prompt-for-everything design and the subagent design on quality. It often did so at a lower cost and latency per task.